**Questions a finance team asks before approving Claude in Microsoft Foundry**

*Where will the charges appear?*
On the Azure bill. Claude in Microsoft Foundry, which serves Claude models through Azure endpoints, is billed through the Azure Marketplace.

*What unit are we charged in?*
Usage is expressed in Claude Consumption Units, abbreviated CCUs. The meter runs hourly, and the invoice is issued once a month in arrears, meaning after the usage has taken place.

*Do we buy CCUs up front, or agree to a minimum?*
Neither. A CCU measures consumption and is not a prepaid credit. You hold no CCU balance that gets drawn down, and you make no CCU commitment.

*How do we see spending before the invoice arrives?*
Use Azure's Cost Management tool, which monitors and forecasts the costs associated with Claude usage. When a cost trend needs an explanation, the engineers have two more standard Azure tools. Azure Monitor tracks API usage along with latency and error rates, and Azure Log Analytics lets them query and analyze request/response logs.

*Who sets up that logging, and who can read the content as a result?*
Your organization configures Azure's logging services inside its own Azure subscription. Turning logging on does not give Microsoft or Anthropic access to your content beyond what is necessary for billing and service operation.

*Where do we find the CCU price?*
The CCU price, the conversion mechanics and the per-model token rates are published under Claude in Microsoft Foundry pricing on Anthropic's pricing page.